**Built-in tool policy**, on the Enterprise Admin Console's **Capabilities** page, is one of the Desktop 3P fields that Claude Code follows for developers signed in to the organization. When an entry is set to `ask`, Claude Code asks the developer before each call that matches the entry. Scripts behave differently: in a script that runs `claude -p`, nobody can answer the question, so Claude Code refuses the call.